**Platform guide: which credentials retrieve Message Batch results?**

The output of a Message Batch, a group of requests handled by the Message Batches API, is fetched from a path ending in `/v1/messages/batches/{message_batch_id}/results`. The documented curl requests cover three platforms, and the credentials depend on where you call Claude.

**If you call the Claude API at `api.anthropic.com`,** use an API key. It is sent as a bearer token: `Authorization: Bearer $ANTHROPIC_API_KEY`. The example for this platform names no workspace.

**If you use Claude Platform on AWS,** use AWS credentials. The request is signed with AWS SigV4, AWS's request-signing scheme, for the service `aws-external-anthropic`, using an access key ID and a secret access key. A session token accompanies it in `x-amz-security-token`.

**If you use Google Cloud (Anthropic managed),** use a token from the gcloud command line. The `Authorization` header is again a bearer header, but its value is the output of `gcloud auth application-default print-access-token`.

| | Claude API | Claude Platform on AWS | Google Cloud (Anthropic managed) |
|---|---|---|---|
| Credential | API key as bearer token | SigV4 signature plus session token | gcloud access token as bearer token |
| Workspace in the example | Not given | `anthropic-workspace-id` header | URL path |
| `anthropic-version` | `2026-10-21` | `2026-10-21` | `2026-10-21` |

The version header is the constant: all three examples send `anthropic-version: 2026-10-21`. The workspace is what moves. AWS takes it as a header, while Google Cloud takes both project and workspace in the path, as `/v1/projects/.../locations/global/workspaces/.../invoke/`.